For each comparable company, Task 3 of the initiating-coverage skill in Anthropic's financial-services repository gathers a set list of data. The market items are current stock price, diluted shares outstanding, market capitalization, total debt and cash (used to calculate enterprise value, or EV) and enterprise value itself. The financial items are LTM (Last Twelve Months) revenue, EBITDA, EBIT and net income, NTM (Next Twelve Months) consensus estimates, revenue growth rate and EBITDA margin.